**Model Builder: An Overview of the Claude Plugin**

Model Builder is a plugin in the Claude marketplace, listed at claude.com/marketplace/plugins/model-builder. Its purpose is building financial models live in Excel, and it covers four kinds: DCF (Discounted Cash Flow), LBO (Leveraged Buyout), 3-statement and comps, meaning comparable company analyses.

The plugin contains six skills: `3-statement-model`, `audit-xls`, `comps-analysis`, `dcf-model`, `lbo-model` and `xlsx-author`. Four of these take their names from the four model types. The remaining two, `audit-xls` and `xlsx-author`, deal with checking spreadsheets and producing them. A seventh item, a component named `model-builder`, is listed apart from the six skills.

That `model-builder` component covers all four model types. Given a ticker and a set of assumptions, it builds DCF, LBO, three-statement and trading-comps models live in Excel. The listing draws a boundary around it: the component is for cases where a clean model is needed from scratch, and it is not meant for updating an existing coverage model.

"Live in Excel" describes work done in a running workbook, but the plugin also provides for sessions that have none. The `xlsx-author` skill writes a `.xlsx` file to disk in headless fashion instead of driving a live Excel workbook. It is intended for managed-agent sessions in which no Office app is open.